**What happens to a key when its owner leaves?**

If the key acts as a person, it quits working once that person leaves the organization. If it acts as a service account, archiving the account ends it. Until then, either kind operates with its account's permissions, and admins can follow usage account by account to confirm it is legitimate. The Claude Console introduced these on August 27, 2026 under the names personal keys and service account keys, while keeping workspace API keys available as a legacy choice.